**Our build needs apt, Maven and Docker's registry. Are those covered by the package-manager option?**

All three are. When `allow_package_managers` is `true` in a Claude Managed Agents cloud environment (beta) with `limited` networking, the sandbox can reach these hosts:

- Ubuntu apt: `archive.ubuntu.com`, `security.ubuntu.com`, `ppa.launchpad.net`
- Java: `repo1.maven.org`, `repo.maven.apache.org`, `services.gradle.org`, `plugins.gradle.org`, `plugins-artifacts.gradle.org`
- Containers: `registry-1.docker.io`, `auth.docker.io`, `production.cloudflare.docker.com`, `download.docker.com`, `ghcr.io`

Anthropic maintains the list and can change it. Access is granted per host, so uploads to these hosts are possible as well as downloads. If your agent processes untrusted input, a prompt injection hidden in it could use them to copy files out of the sandbox.